`write-values` is a skill included in the Timebase Historian plugin from the Claude marketplace. It writes time-series values into tags in the Timebase Historian, a time series historian, and the listing specifies that these are existing tags. The kinds of values it names are manual readings, lab results, values from a file or from a calculation, and test data.